**Q: I work in finance, not engineering. Each quarter I need to bill our internal teams for their share of Claude API spending. What can our developers pull for me?**

Ask them to use the Usage & Cost Admin API, and specifically its Cost API endpoint, which returns financial data in USD. For cost analysis it supports three things that fit your job:

- Detailed cost breakdowns by service type.
- Spending trends across workspaces, which is how expenses get attributed to teams or projects.
- Reports for finance and chargeback scenarios, where each team is charged for its own consumption.

Your developers will need an Admin API key from the Claude Console. Note one gap before you reconcile: Priority Tier costs use a different billing model and never appear in the cost endpoint.